**I keep losing the one conversation I actually reuse on claude.ai. Any fix?**

Rename the conversation and pin it in your Claude sidebar. A clear name tells you which chat it is, and pinning makes it easy to find again, which suits a chat that you will return to over a long period. The Claude Academy course AI Fluency for Scientists (beta) has learners do both: they rename a conversation "AI Fluency course chat", pin it, and use it for most of the course. If you aren't sure how to pin a chat, you can ask Claude.